**Self-test: which Claude Code release, and under what condition?**

For each situation, name the release and the detail that matters. The choices are Claude Code 2.1.229 (August 12, 2026) and 2.1.232 (August 13, 2026).

1. A developer runs `/code-review` at xhigh effort and it goes to a background agent.
2. An IDE supplies the plugin directory to Claude Code by printing it.
3. Sibling agents in a workflow fan-out are staggered.
4. A user finds Fable 5 in `/advisor`.
5. Someone moves five sessions at once in the VS Code sidebar.

**Answers**

1. Version 2.1.232. High, xhigh and max effort began running in a background agent, joining the other effort levels of `/code-review`.
2. Version 2.1.229, which added plugin marketplace `command` sources. The local command's printed directory is re-resolved every session and applied with no restart. Setting `mode: "link"` uses that directory in place.
3. Version 2.1.229. It staggered siblings that share the same prompt prefix so that subsequent agents read the cached prefix and do not pay for it again. `CLAUDE_CODE_WORKFLOW_PREFIX_STAGGER_MS=0` turns the stagger off.
4. Version 2.1.232, which offered Fable 5 as an advisor again, for organizations with Fable access. Usage-credits consent is set up through `/model fable`.
5. Version 2.1.229, which added session groups to the sidebar. Shift-click or Cmd/Ctrl-click moves several sessions together, and right-clicking creates, renames or deletes a group.